Onboarding a newly formed hardware division, an IT engineer at a musical-instrument maker installs Claude's app on the division's github.com organization and assumes that Claude in Slack can now be given its repositories.

For repository entries in a Claude Tag Bundle, what matters is a connected GitHub organization, and the test depends on the host. On github.com, two things must be true: the organization has Claude's GitHub App installed, and it's connected in claude.ai. The engineer still has the second step to do. On a GitHub Enterprise host that's set up in claude.ai, the organization needs that host's GitHub App installed.

A personal account doesn't count as connected, and neither does a suspended installation. These rules belong to the Claude Tag API, a beta available to Claude Enterprise organizations only.